**Keep your own copy of what you upload**

A client application that expects to retrieve an original file from a self-hosted Claude Managed Agents server will find that uploads can't be downloaded. The application can still see the file in a listing, inspect its metadata, or remove it. It can also show the file to an agent by using it in a message's `document` or `image` block, and the server then includes it in that session's model requests. These rules describe the Files API, in preview on self-hosted servers.